**`limit` on Get Cost By Dimension**

`limit` sets how many rows a page holds on the Claude API's beta endpoint `GET /v1/organizations/analytics/cost`. It accepts 1 through 1000 and defaults to 20. One exception applies: grouping by `cost_type` or `token_type` fans a row out into several, one per cost component or token type, and those fan-out rows are not counted against `limit`. The response's `data` array can therefore be longer than the number requested. The endpoint is closed to organizations with HIPAA readiness enabled.

```http
GET /v1/organizations/analytics/cost?starting_at=2026-09-01T00:00:00Z&group_by[]=model&group_by[]=cost_type&limit=50
anthropic-beta: analytics-usage-cost-2026-08-24
```